**`secrets.json` in the MCP Inspector container**

`secrets.json` is the file that the MCP Inspector uses as its secret store in Docker when a volume is mounted on `/home/node/.mcp-inspector`. It lives on that volume with mode `0600`, survives a restart, and is plaintext unless a key is provided. Without the volume, secrets are held in memory and last for the session only. The choice depends on the volume because a container has no OS keychain.